**Test plan: a mock of the Claude Tag API's organization restrictions**

We are mocking the Claude Tag API (beta, Claude Enterprise organizations only) to test code that replaces a Bundle's plugin list. A Bundle is the Claude Tag object holding instructions, repositories, plugins, credentials, and domain entries. Each case below states what the mock should return.

**Case 1: removal passes.** Send a shorter list with no new IDs for three organizations: one approved for a customer-managed encryption key (CMEK) or where Anthropic cannot rule one out, one storing data outside the US, and one not enabled to run Claude's sessions in the cloud. All three succeed.

**Case 2: undo may fail.** For the same organizations, send the original list again. Restoring the plugin is an addition, so the client must cope with a refusal: `400` `cmek_not_ruled_out`, `503`, or possibly `403` `remote_sessions_not_enabled`, in that order of organization.

**Case 3: mixed request.** Drop one plugin and add another in one call from a restricted organization. The mock refuses it, and a follow-up read must show the dropped plugin still present, since no part of the request is applied.

**Case 4: overlapping restrictions.** Give one organization both a restricted compliance configuration, such as zero data retention, and data storage outside the US. An add returns `403` `compliance_configuration_restricted` and not `503`, because the first matching restriction decides and compliance ranks first. Combining compliance with CMEK use gives the same `403`.

**Case 5: reads.** The restriction checks skip reads, so listing and fetching succeed. Add one variant for an organization that uses CMEK, in which a read returns `403` with no `error_code`. The client must not assume that the field exists.